**`TypeError` when creating the Claude client after upgrading to SDK 1.x**

A `TypeError` raised while constructing `Anthropic(...)`, in Python code just moved from `anthropic` 0.x to 1.x, is what happens when `http_client=` receives a client built with the original `httpx` package. The failure occurs at construction time. Version 1.x runs on `httpx2`, an API-compatible fork of `httpx`, so the fix is to build the client from that package or to use the SDK's own `httpx2`-based class:

```python
from anthropic import Anthropic, DefaultHttpxClient

client = Anthropic(http_client=DefaultHttpxClient())
```